**Q: I'm fairly new to Claude Code and I keep a few terminals open, and honestly they all look identical. Can I give a session its own color or label so I can tell which is which?**

You can do both. Claude Code 2.1.75 added the `/color` command for all users, and it sets a color for the prompt bar in your session. The same release began displaying the session name on the prompt bar when you use `/rename`. To mark a session, run `/color` to set its prompt-bar color and `/rename` to give it a name, and both cues then appear on that session's prompt bar.